**Q: I was poking around the anthropics/claude-plugins-community repo on GitHub and found a `.github/actions` folder. What lives in there?**

That directory holds the CI tooling for the plugin marketplace, in the form of three composite actions designed to work as one system. `validate-plugins` serves as the gate, `bump-plugin-shas` is the maintenance loop, and `scan-plugins` is the policy layer.

Before building on them, note the status of the repository itself. The README of anthropics/claude-plugins-community marks it as deprecated and says that it will be archived and then deleted. The README sends people looking for plugins to claude.ai/plugins, and it warns that plugins installed from this marketplace may stop loading and should be installed again from there.